Reviewing a whole TikTok Ads Manager account involves several questions, and tracking is the one checked first. Others include whether every ad group is able to leave learning on the event it optimises for, how attribution is set, how campaigns and ad groups are organised, and what the budget split looks like. The Claude marketplace plugin TikTok Ads Skills by PaidSync.ai lists this end-to-end review under its tiktok-account-audit skill.